The policy-lookup skill of Anthropic's human-resources plugin lists three "Important guardrails" for Claude. The first is to always cite the document and section that the information came from. The second reads: "If no policy is found, say so clearly rather than guessing". The third applies to legal or compliance questions, for which Claude is told to recommend consulting HR or legal directly.